**Two suspects behind a command that never returns**

In a family-history tool under development, the agent announces that it will sort a folder of census transcriptions, and then its command never comes back. The developer can't tell whether something is broken or merely busy.

On the Docker Compose stack of self-hosted Claude Managed Agents, a development setup, a tool call that never finishes has two documented causes. Both involve the workers, which run each session's sandbox container.

The first cause is that no worker is polling the environment. The workers' log shows this:

```bash
docker compose logs sandbox
```

The second is that the workers are running but all 10 are taken by other sessions, so this session's tool calls wait. Count the containers to check:

```bash
docker ps --filter label=cma-server.sandbox
```

A list of 10 containers points to the second cause, and archiving unused sessions releases workers.